`widgets` became a reserved MCP server name in Claude Code 2.1.285, released September 29, 2026. The reservation applies in cloud sessions and on self-hosted runners. A user's own MCP server registered as `widgets`, or under a close spelling such as `widgets_`, no longer loads in those environments, and the fix is to rename the server.